`created_at` on a remote session in the Compliance API (Claude Enterprise only) records when the session began. It does not necessarily record when a Cowork scheduled task ran. A cloud run of such a task can start a new session or continue an existing one, and in the second case the timestamp stays at the session's beginning. The continuing run also leaves `scheduled_task_id`, the ID of the task whose run started the session, as it was.